A data scientist switches between several Claude models during the week and wonders whether Claude Code gives each of them the same built-in instructions. She has also been annoyed by pick-an-option questions that came up when the answer was already clear from what she had written.

Claude Code 2.1.154 addressed both points. It made the lean system prompt the default for all models except Haiku, Sonnet, and Opus 4.7 and earlier. Opus 4.8, introduced in that same release, falls outside those exceptions.

On the interruptions, the 2.1.154 changelog said that Claude now reserved the multiple-choice question prompt "for decisions it genuinely cannot make itself, instead of asking when it already has enough context to proceed."